With a list of 80 company domains that one rep worked in October, a CRM administrator wants to see which of those companies later opened deals. Path A, the action-first domain match in the roi-attribution skill of the partner-built Common Room plugin, has Claude do this in two queries.

The first is `list_objects` with objectType `Object` and the Account's `cot_` object type id. It applies `stringListFilter any` to the Account's domain field, at most 50 domains per call (two calls here), and adds a nested Opportunity group:

```json
{"type":"and","target":"Object","objectConfigId":"<opp cot>","targetAssocPaths":null,"clauses":[type/stage filters, created after window start]}
```

It returns each account's name and domain field. The second query fetches the opportunities themselves: opportunity `Object` records created after the window start, with a nested Account group whose domain is `any [matched domains]`, returning name, stage, amount, created and close.